Priya runs a small ceramics export business and takes payments in several countries. She already uses Claude for drafting emails and wonders whether it can connect to the company that handles her international money. A friend tells her to look in the Claude marketplace on claude.com, where partners list plugins that add outside services to Claude.

Airwallex has a plugin listed there under the tagline "Manage global finances." Its listing says the plugin will "Bring Airwallex's global financial capabilities to Claude." The page carries an "Add to Claude" button, which opens in a new tab. Because Priya holds an Airwallex account, this is the listing that matches her question, and the description is Airwallex's own account of what the plugin offers inside Claude.